Before approving a rewritten prompt for a Claude-driven game character that talks with players, a producer asks how long players will wait for a line of dialogue. The developer's slide offers only percentage improvements over the old prompt, which leaves the question open.

An eval for a Claude app should report side-channel metrics, the measurements such as latency, cost and output tokens that sit beside the quality score, as absolute numbers first. A result reads like this:

```
19.8 s/turn, $0.031/call, 480 output tokens
```

Only after that comes the relative change, such as "33% faster than baseline." The absolute value is what is felt in production, and a percentage without it hides whether the figure is 2 s or 20 s. Seeing 19.8 seconds per turn, the producer can judge directly whether players would tolerate the pause.